A contest grader flagged a suspiciously short step in a proof, and she worries that the agent assigned to repair it will glance at the step and wave it through.

The math-olympiad skill (`anthropics/claude-plugins-official`) guards against that. Its verifier pattern #40 fires on a one-line proof that is too clean. When #40 has fired, the reviser, the agent that fixes the proof, gets a stronger brief: the Adversarial Brief template from §7 of `references/adversarial_prompts.md`. The brief forces a binary choice: "the general lemma is obviously false (here's a 2×2 counterexample) — so either find what's special about THIS case, or find where the proof breaks." With only those two outcomes available, the reviser cannot return "looks fine."